Requires Investigation is the third category of reconciling items in the `reconciliation` skill of Anthropic's finance plugin (anthropics/knowledge-work-plugins), reserved for items that cannot be immediately explained. It includes unidentified differences with no obvious cause, disputed items whose amounts are contested between parties, aged outstanding items that have not cleared within expected timeframes, and recurring unexplained differences of the same type appearing each period. The skill's action for them is to investigate the root cause, document the findings and escalate if unresolved.